A QA engineer is building an agent that clicks through a web shop's checkout to test it. To avoid reprocessing the agent's tool descriptions on every step, he tried attaching a caching marker to the settings of one individual tool in the group, and it wasn't accepted.

In the Claude API, computer use and browser use each come as a toolset, a group of member tools that load as one definition. For that reason, the prompt caching marker `cache_control` isn't accepted inside a member's `configs` entry. It belongs on the toolset entry itself in the `tools` array:

```json
"cache_control": { "type": "ephemeral" }
```

With the marker moved there, the cache breakpoint (the point up to which the prompt prefix is cached) lands after the toolset's definition. The rule is the same for the computer use toolset and the browser use toolset.